A prefill is developer-written text at the start of the `Assistant` turn. On Claude models that support prefilling, the response continues from the end of that text and does not repeat it. Given this prefill:

```xml
<report>
    <summary>
        <metric name=
```

the output in a sales report example begins:

```xml
"total_revenue">$842,567.00</metric>
```

Support for prefilling is absent on Claude 4.6 and later models and on Claude Mythos Preview.